Forty years of scanned parish records sit on a genealogy society's server, and a volunteer developer must put a figure on transcribing them before the committee votes. Her first estimate multiplies the page count by Claude's ordinary per-token prices, and the total looks too high to pass.

Since she can submit the records as one bulk job, the Message Batches API fits, and its prices are lower. The batch discounts are in the full price list at https://platform.claude.com/docs/en/about-claude/pricing, the Claude Platform Pricing page, which also lists prompt caching rates.

Batch API requests get a 50% discount on both input and output. Claude Sonnet 5, which accepts text and images and returns text, has base prices of $2 per million input tokens and $10 per million output tokens. Halving them gives $1 and $5 for her revised estimate.